Two places can still reference the MCP servers behind a tunnel that may have been breached: Managed Agent sessions, and Messages API requests that list the server URLs under `mcp_servers`. Both need cleaning up, by taking the servers out of those sessions and dropping the URLs from later requests. The breach procedure for Claude Platform MCP tunnels, which are in research preview, calls this detaching the upstream MCP servers.